**An app on Zapier can still fail to match**

Being listed on Zapier is not enough: if the app is missing the particular action a business owner's scope requires, it doesn't count as a match, and the work moves to `discovery.md`, section 3, with a plain explanation. A missing field is likewise treated as a deviation to raise ahead of the build, which is why fields get inspected first. Selection stays minimal, with a single search or read action plus as few write actions as will do the job, driven by the scope instead of the app's page. These rules belong to the build-connector skill in Anthropic's small-business plugin.